A few failures among thousands of test cases do not spoil a bulk evaluation on Claude, because a failing request has no effect on how the rest of its batch is processed. The application is left with two duties. It should look at the processing status at regular intervals, and it should have a way to try the failed requests again. Both practices belong to effective use of the Message Batches API.